**A 150-pixel thumbnail and a jar of beads**

Two requests to Claude Sonnet 5.6 call for caution. A 150-pixel thumbnail falls below 200 pixels, a size at which the model might invent details or err, just as it might with a rotated or poor-quality picture. A clear version without blur or pixelation is the better input. Asking how many beads fill a jar yields only an estimate, since many small objects are hard to count exactly. These are the accuracy and counting limitations of Claude vision.